`tunnel-gateway` and `mcp-proxy` both name the proxy image for MCP tunnels in Claude Enterprise, in different versions. `mcp-proxy` belongs to Helm chart 2 from the research preview, and `tunnel-gateway` belongs to the current release. Anthropic's release workflow signs `tunnel-gateway`, but Helm, Argo CD and Docker don't check that signature, so it has to be verified before each install or upgrade. The digest for that check comes from the MCP tunnel releases page and not from the registry, because older signed releases also pass the signature check.